October 12 and October 23 were the two dates set for one step in becoming a Claude Corps Cohort 2 host: opening on the first, due on the second. That step is the intake interview, in a revised form. An organization deciding who should complete it, or wanting to know its contents and how to get ready, can find those topics in the on-demand webinar "Claude Corps Cohort 2: How to Become a Host Organization".